**Where does a conversation go between two small requests?**

When a client of the Claude Messages API sends only its newest messages, the earlier turns have to wait somewhere. They sit encrypted in memory, under a key that the server manages, and never reach durable storage; deletion follows within 1 hour of the last use. The feature doing this is message threads, in beta with the `thread` field and the header `message-threads-2026-08-12`. It lacks ZDR eligibility, though other ZDR eligible features remain usable as before.